**We're moving a long-running chat service to Claude Platform on AWS. It asks Claude for summaries when our code decides to. Which models can we keep using for that?**

The feature you're describing is on-demand compaction, and Claude Platform on AWS offers it in beta on the Messages API, with the `compact-2026-09-04` beta header. These models support it there:

| Family | Versions |
| --- | --- |
| Claude Fable | 5.2, 5.1, 5 |
| Claude Opus | 5.6, 5.5, 5, 4.8, 4.7, 4.6 |
| Claude Sonnet | 5.6, 5.5, 5, 4.6 |
| Claude Haiku | 5.5 |

No Claude Mythos models are listed for this platform. If your service currently compacts with a Mythos model on the Claude API, pick one from the table for the move.